**Actions newly blocked on a Mac after a Claude Desktop update**

A Mac user in Cowork or Chat, or in the Code tab of a third-party deployment, could find an action stopped by a plugin that had previously let it through. The cause was a different way of running plugin hooks on macOS, introduced on 2026-11-24 with Claude Desktop v7.37095.0. The recommended precaution was a trial on a single Mac: install that version there, test the plugins' hooks, and only then update the remaining computers.